**`list_sessions()`, `get_session_messages()` and related session functions**

`list_sessions()` and `get_session_messages()` are top-level functions that the Claude Agent SDK for Python added in version 0.1.46 for retrieving past session data. `tag_session()`, which included Unicode sanitization, and `rename_session()` followed in version 0.1.49. `get_session_info()` arrived in version 0.1.50 to retrieve session metadata, and that release also added the `tag` and `created_at` fields to `SDKSessionInfo`.